A pre-flight checklist app for hobby drone pilots receives a `get_weather` call that has no location in it. The app, which runs `claude-opus-5-6` on the Claude API, currently throws away the conversation and asks the pilot to start over.

The conversation can continue. Keep the earlier messages, add Claude's response content unchanged as an `assistant` message, and directly after it send a user message whose `tool_result` block describes the invalid call:

```json
{
  "role": "user",
  "content": [
    {
      "type": "tool_result",
      "tool_use_id": "toolu_01A09q90qw90lq917835lq9",
      "content": "Error: Missing required 'location' parameter",
      "is_error": true
    }
  ]
}
```

Here `tool_use_id` matches the `id` of the faulty `tool_use` block, and `is_error` marks the call as invalid. Claude can then issue the call again with the missing information filled in. Limit how many such retries the loop permits. During development, the best approach is to rerun the request with more-detailed tool `description` values.